**Does Claude Cowork always work through a job as one agent, or can it split things up?**

It can split things up. For complex work, Claude Cowork may spin up multiple sub-agents, meaning additional agents working under the main task, and these run in parallel. Anthropic's Claude Cowork product guide describes this as something Claude may do, and it ties the behavior to complex work. You should therefore not expect sub-agents on every task you hand to Claude Cowork.